A developer upgrades her recipe-trends assistant from `web_search_20250305` to `web_search_20260209` and notices code execution results in responses, although she never added a code tool. She wants to know why, and how to get plain searches back.

The explanation is `allowed_callers`, a parameter accepted by every version of Claude's web search tool. It controls whether Claude calls search directly or from code execution through dynamic filtering, in which Claude writes and runs code that filters results before they reach the context window. On `web_search_20260209` and later, the default is `["code_execution_20260120"]` instead of `["direct"]`. Dynamic filtering is available with Claude 4.6 and later models and Claude Mythos Preview.

To search directly in the Messages API, she sets the field herself:

```json
{
  "type": "web_search_20260209",
  "name": "web_search",
  "allowed_callers": ["direct"]
}
```